**Listing a skill's versions from a Google Cloud project**

A gcloud access token authenticates the request below, and the project and workspace are identified in the URL path instead of in headers:

```bash
curl https://claude.googleapis.com/v1/projects/$ANTHROPIC_GOOGLE_CLOUD_PROJECT/locations/global/workspaces/$ANTHROPIC_GOOGLE_CLOUD_WORKSPACE_ID/invoke/v1/skills/$SKILL_ID/versions \
    -H 'anthropic-version: 2026-10-21' \
    -H "Authorization: Bearer $(gcloud auth application-default print-access-token)"
```

`ANTHROPIC_GOOGLE_CLOUD_PROJECT` supplies the project, `ANTHROPIC_GOOGLE_CLOUD_WORKSPACE_ID` the workspace, and `SKILL_ID` the skill whose versions are wanted. The command is the Claude API's beta List Skill Versions call in its Google Cloud (Anthropic managed) form.